At an engineering company on Claude Enterprise, administrator Wei gets three requests in a week. One designer wants to pass a workflow to two teammates, a manager wants to hand one to her entire department, and an analyst wants his listed for the whole company.

Each request maps to a different control. Skill sharing lets users share a skill or plugin with specific colleagues, which covers the designer. Share with groups lets them share with an entire group, which covers the manager. These two toggles are independent, so Wei can allow either without the other. In both cases recipients find the item in the "Shared with you" section of their skills list.

The analyst's request involves neither toggle. Whether users can add skills and plugins to the organization library depends on the Publishing setting, on the "Policy" tab of Organization settings > Plugins & skills.